**Reading the stop reason in streamed and non-streamed Claude responses**

Each successful response from the Claude Messages API carries a `stop_reason` field that explains why generation ended. A non-streaming call exposes it directly as `response.stop_reason`. A streamed response arrives as a sequence of events, so the value has to be picked out of the right one.

The opening `message_start` event contains `stop_reason`, but its value there is `null`. The actual value comes in the `message_delta` event. No other event type provides it.

With the Anthropic Python SDK, the reading code filters on the event type and tests that the value is set:

```python
client = anthropic.Anthropic()

with client.messages.stream(
    model="claude-opus-5-6",
    max_tokens=1024,
    messages=[{"role": "user", "content": "Hello!"}],
) as stream:
    for event in stream:
        if event.type == "message_delta":
            stop_reason = event.delta.stop_reason
            if stop_reason:
                print(f"Stream ended with: {stop_reason}")
```

The path is `event.delta.stop_reason`, one level below the event itself.

Python developers who want long outputs cannot avoid this pattern. The Python SDK requires streaming once `max_tokens`, the cap on output length, goes above about 21k. A non-streaming request has to stay under that line, and `max_tokens=20000` is a value that does. An application that raises the cap past it must switch to streaming, and its stop reason check moves from the response object into the `message_delta` branch of the event loop.